One pipeline or all of them, one test or many: these questions come first when triaging CI test failures. They are answered by setting the last 6 hours of per-pipeline failure rate against the same window from the previous day, using a query on the metrics source (written as the placeholder `{{metrics}}`):

```
(query: {{metrics}} → ci.test.failure_rate by pipeline)
```

Anthropic's On-Call Kit names this step "Scope it" in its worked-example test-failures reference, whose content is fictional and intended for replacement.